PDF work can be split across four files when it is packaged for Claude as an Agent Skill, a directory of instructions and resources on Claude Platform. The main instructions go in `SKILL.md`. Form-filling guidance gets a separate file, `FORMS.md`, while the detailed API reference is kept in `REFERENCE.md`. The utility script `fill_form.py` sits one level down, under `scripts/`. This layout is the example custom Skill named `pdf-processing/`.